When should an Android app subscribe to meeting status callbacks while joining a Zoom meeting as an attendee? The subscription belongs before the join call returns, not afterward. That timing is the last of four steps in the join (attendee) pattern for the Android Meeting SDK, which the partner-built Zoom plugin for Claude documents in the anthropics/knowledge-work-plugins repository on GitHub.